**The LTM column in the S&P Global IB/M&A tear sheet**

The Financial Summary of the investment banking / M&A tear sheet in S&P Global's tear-sheet skill uses three actual fiscal years as column headers. When LTM (last twelve months) data is available, Claude adds an LTM column to the right of the most recent fiscal year and labels it "LTM [quarter end date]", for example "LTM Q3 2025". The skill gives two reasons: bankers work off LTM for valuation cross-checks, and a view limited to fiscal years can be 6+ months stale.